**A while back I ran /terminal-setup in Zed, Claude Code said the binding was installed, and later I noticed all my own keybindings were gone. What happened, and can I get them back?**

You may have run it on a Claude Code version older than v2.1.247. Those versions of `/terminal-setup` couldn't parse a Zed `keymap.json` containing `//` comments or trailing commas. In that case the command overwrote the whole file so that it held only Claude Code's own binding, and it still reported the binding as installed. To recover a keymap that such a version replaced, restore it from the `.bak` backup file. From v2.1.247 on, comments and trailing commas are allowed, and when `/terminal-setup` can't complete the update it leaves the keymap as it was.